**Why a returning Claude user sees old chats but not old projects**

A person who rejoins a Claude Team or Enterprise organization may find their earlier chats back in place while their earlier projects are missing. The chats associated with those projects are missing as well, and even private projects the person created themselves do not come back. This partial restoration is the defined outcome when a removed member is re-added to the same organization using the same email address.